The lead developer of a furniture maker's internal parts-catalog assistant has gathered every detail from Legal, Finance and Security, and now needs to know where to hand it all in. The company uses Claude Platform directly.

Enterprise Frontier Safeguards (EFS, in beta) can be turned on only by companies that Anthropic approves, and the application lives in the Verification Portal. On Claude Platform the steps are:

1. Open https://portal.anthropic.com/programs/efs-application and sign in with a Console account. Anyone creating an account selects **Company or organization**.
2. Select the organization that applies.
3. Click **Start application** and follow the prompts.

He needs the Organization Admin role in the applying organization and in each organization already linked to it in the portal, plus a work email on the company's domain. An individual account can't apply, and the company applies only once.